The build-connector skill in Anthropic's Small Business plugin makes an existing Claude connector or MCP server the first choice for linking a tool, provided one exists in the Claude connector directory (or the MCP registry) and covers the need. The skill gives three reasons: someone else maintains it, it survives vendor API changes, and there is nothing custom to break. The work involved is to install it, authenticate, and verify its scope, which usually takes minutes.